**Tools with `eager_input_streaming` can yield input that cannot be run**

`eager_input_streaming`, set to `true` on a user-defined tool, turns on fine-grained tool streaming in the Claude API, and the input accumulated for a call to that tool might be invalid or incomplete JSON. Such input cannot be used to run the tool. The application's next move is to report the failure back to Claude. One case is excluded from that reporting: a strict tool call whose content block stays open. That call gets no failure report and is left out of the next request.